**Q: Each thread in a Claude Managed Agents workflow run has its own context, so my three reviewer agents are fully isolated from one another, right?**

Only their conversations are isolated. In Claude Managed Agents (beta), a thread is a context-isolated event stream with its own conversation history, but all the threads of a dynamic workflow run share the session's container and files. A reviewer can therefore read a file that another reviewer wrote. When agents are meant to judge independently, their prompts have to keep them away from each other's files. Read the workflow the agent wrote and look for reviewer prompts that lack such an instruction, since that gap is a flaw worth fixing.